**Structure of the `budget` object**

The `budget` object on a Claude Managed Agents session (beta) has two fields. `type` always takes the value `"limit"`. `max_list_cost` is the cap itself and contains `amount` (US cents, as a string) and `currency` (an uppercase ISO-4217 code, for which only `USD` is supported). A $5 cap in Python looks like this:

```python
budget={
    "type": "limit",
    "max_list_cost": {"amount": "500", "currency": "USD"},
}
```

SDK spellings differ: C# and Go use `Budget` and `MaxListCost`, while Java and PHP write the cap field as `maxListCost`.